Amara administers Claude for a marketing agency on a Team plan. A freelancer on a personal Pro plan says that the agency's design-tool connector gives Claude ready-made campaign playbooks in chat, yet the agency's staff never get them.

Those playbooks are skills served by the connector's MCP server through Skills over MCP. They load in Claude chats on the web and in the desktop and mobile apps, on Pro, Max, Ultra, Team, and Enterprise plans. For members who sign in on a Team or Enterprise plan, the organization must turn skills on before Claude can load them, so that is the step Amara has to take.

Two caveats remain afterward. Anthropic keeps skills off for some connectors, and Claude can ask the user before it loads a skill, so her staff may see a request to confirm.